As a measurement, baseline latency records the time a Claude model takes to process a prompt and generate the response. It does not consider input tokens per second or output tokens per second, where tokens are the units that language models count instead of words. Its use on the Claude API is to provide a general idea of how fast the model is.